**`setup init` in MCP Tunnels**

`setup init` is a subcommand of the setup binary for MCP Tunnels, the private beta feature that connects Claude to MCP servers in a private network. It creates a tunnel via the Tunnels API, generates a CA and a server certificate, registers the CA, and writes all outputs. On Kubernetes the binary runs as a Helm hook and CronJob. With Docker Compose it runs inside the gateway container:

```shell
docker compose run --rm setup <subcommand>
```